# Worked example: assigning severity levels in an MCP server

An existing Model Context Protocol (MCP) server fronts a database and still uses Logging, which is deprecated as of protocol version `2026-07-28`. Its maintainer wants every event to carry the right level. MCP adopts the standard syslog severities from RFC 5424, eight in all, running from `debug` at the bottom to `emergency` at the top.

| Event in the server | Level | Reason |
| - | - | - |
| A function is entered or exited | `debug` | Detailed debugging information |
| An operation reports its progress | `info` | General informational message |
| The configuration changes | `notice` | Normal but significant event |
| A deprecated feature is used | `warning` | Warning condition |
| An operation fails | `error` | Error condition |
| A system component fails | `critical` | Critical condition |
| Data corruption is detected | `alert` | Action must be taken immediately |
| The whole system fails | `emergency` | System is unusable |

The rows are ordered from least to most severe, so `notice` ranks between `info` and `warning`, and `alert` ranks above `critical`.

A failed database connection is an operation failure, which makes it an `error`. The server reports it as a JSON-RPC notification with the method `notifications/message`, placing the severity in `level`, the optional logger name in `logger`, and the payload in `data`:

```json
{
  "jsonrpc": "2.0",
  "method": "notifications/message",
  "params": {
    "level": "error",
    "logger": "database",
    "data": {
      "error": "Connection failed",
      "details": {
        "host": "localhost",
        "port": 5432
      }
    }
  }
}
```